**Testing a `SubagentStop` hook (Claude Agent SDK)**

`SubagentStop` callbacks in the Claude Agent SDK run when a subagent finishes, so testing one requires a subagent to do some work. Register the callback, then ask the agent to delegate a small task to a subagent, such as listing the files in the current directory. With the Python callback below, the `[SUBAGENT] Completed:` lines appear with the subagent's ID and transcript path once the subagent is done.

```python
async def subagent_tracker(input_data, tool_use_id, context):
    print(f"[SUBAGENT] Completed: {input_data['agent_id']}")
    print(f"  Transcript: {input_data['agent_transcript_path']}")
    return {}


options = ClaudeAgentOptions(
    hooks={"SubagentStop": [HookMatcher(hooks=[subagent_tracker])]}
)
```